An infrastructure engineer maintains a home-made proxy in front of her company's model provider. The proxy drops any header or body field that isn't on a list she edits by hand. Whenever Claude Code updates, she has to compare its traffic against that list to see whether something new is being stripped.

Claude apps gateway removes this chore. It is Anthropic's own gateway, a self-hosted service between Claude Code clients and the model provider, and it is tested alongside each Claude Code release. It forwards the `anthropic-beta` values and the request fields that Claude Code sends, and operators don't maintain a separate allowlist for them.

To switch, she runs the gateway from the `claude` binary with `claude gateway --config gateway.yaml` and has developers sign in to it in place of her proxy. The hand-edited list is then no longer part of her release routine.